A platform engineer wants to run an unfamiliar script on her laptop while limiting which files it can touch and which sites it can reach. She would rather not build a container for the job.

Anthropic Sandbox Runtime (`srt`), in the GitHub repository anthropics/sandbox-runtime, fits that case. It is a lightweight sandboxing tool that enforces filesystem and network restrictions on arbitrary processes at the OS level, and it requires no container. It relies instead on the operating system's native sandboxing primitives (`sandbox-exec` on macOS, `bubblewrap` on Linux) and on proxy-based network filtering. Her script is only one possible target: `srt` can sandbox agents, local MCP (Model Context Protocol) servers, bash commands and arbitrary processes. She wraps a command by passing it to `srt`:

```bash
srt "cat README.md"
```